**Two mid-2025 identifiers that Anthropic's TypeScript SDK picked up**

On 2025-08-13, release 0.60.0 of Anthropic's TypeScript SDK extended its list of betas with a context-related entry, `context-1m-2025-08-07`. About two months before, on 2025-06-11, the client had begun supporting fine-grained streaming for tools. That change shipped in `anthropic-sdk-typescript` 0.54.0, and the identifier it covered was `fine-grained-tool-streaming-2025-05-14`.